**Loaded skills take up conversation space in Claude Code**

Room in a Claude Code conversation is consumed by every skill that loads into it. Without a view of which skills sit idle and how much context they occupy, a user deciding what to remove would be left to guess. Claude Code answers this with a command that identifies the loaded skills going unused, states their cost in context, and so points to the ones to remove:

```
/skill-doctor
```